**Q: The async call that was pending at compaction has now returned. Time to send `"thread": {"type": "create"}` again with my whole history?**

Not yet, and not with the whole history. Once you've dropped `thread` because an async tool call was running at a `compaction` block, the call finishing isn't the signal to return to a Messages API message thread (beta header `message-threads-2026-08-12`). Keep sending the conversation without `thread`, still with the `compact_20260112` edit, until a later `compaction` block meets two conditions: it has a summary, and no call is running at it. Start the next thread from that block alone. A block that lacks a summary, or that arrives while another call is running, doesn't qualify. This applies to the one form of threshold compaction allowed on a thread.